The `build-zoom-contact-center-app` skill, the Zoom plugin's reference for Zoom Contact Center, names four engagement state changes that an integration handles: `start`, `hold`, `resume` and `end`. The skill puts them in step six of its common lifecycle pattern, together with context switching. That step follows starting the flow and precedes ending it and releasing resources.